`az keyvault key create` makes the Azure Key Vault key for Claude's customer-managed encryption keys (CMEK). This form creates an AES key, limits it to wrapping and unwrapping, and adds the organization tag, where `<ORGANIZATION_UUID>` is your Anthropic organization ID in lowercase:

```bash
az keyvault key create \
  --vault-name <your-vault-name> \
  --name <your-key-name> \
  --kty oct-HSM --size 256 \
  --ops wrapKey unwrapKey \
  --tags anthropic-org-<ORGANIZATION_UUID>=true
```

For an RSA key, replace `--kty oct-HSM --size 256` with `--kty RSA-HSM --size 3072` in a Premium vault, or with `--kty RSA --size 3072` in any vault.